**Q: Deny-instead-of-prompting in Claude Code: which version, and does it work outside the terminal?**

The setting is `permissions.denyInsteadOfPrompting`, and it is available from Claude Code 2.1.319. When it is true, a tool call that would have waited for your approval at a permission prompt is denied and the turn continues. It is not limited to the terminal. The setting works in six places:

- terminal sessions
- `-p` runs
- the VS Code extension
- local desktop sessions
- subagents
- agent teams

If you plan to rely on it for unattended work, check that you are running Claude Code 2.1.319 or later.